# Worked Example: Planning Calls for a New Service Account Member

An administrator wants to see which service accounts belong to a workspace, add one as a member, and later change that membership. The Claude API's beta organization API has a Service Account Workspace Member endpoint for each step. In the paths below, `{workspace_id}` stands for the workspace and `{service_account_id}` for the service account.

She begins with credentials. She holds an Admin API key, but these endpoints do not accept one. They need an OAuth access token with the `org:admin` scope, which comes from a workload identity federation (WIF) rule or from a login command. She chooses the command:

```
ant auth login --scope org:admin
```

To see the current members, she plans a call to List Service Account Workspace Members:

```
GET /v1/organizations/workspaces/{workspace_id}/service_accounts
```

Adding a member takes the same path with a different method. This is Create Service Account Workspace Member:

```
POST /v1/organizations/workspaces/{workspace_id}/service_accounts
```

For the later change she needs Update Service Account Workspace Member. Its method is POST as well, so what separates it from Create is the service account ID at the end of the path:

```
POST /v1/organizations/workspaces/{workspace_id}/service_accounts/{service_account_id}
```

Her plan ends with three calls: one GET and two POSTs. List, Create and Update each state the same requirement of an `org:admin`-scoped OAuth access token, and each excludes Admin API keys, so the key she started with plays no part in any of them.